In finance and law, a critical decision can depend on several steps of reasoning across thousands of dense documents. Knowledge workers in these fields need a way to process that material and draw out insights they can act on. Hebbia built its platform for this work, and according to its Claude customer case study, the company uses Claude to power the analysis of those large, complex document sets.